Developers who read the Model Context Protocol (MCP) specification are among those who mainly notice the decoupling of request payloads from RPC method definitions. With inline definitions, a reader had to work through the JSON-RPC transport structure just to understand the data being exchanged, and separately named payload schemas were meant to make that clearer. Running MCP clients and servers that already comply see identical JSON and are not the ones primarily affected. The reader-facing change comes from SEP-1319, a proposal created on 2025-08-08, which also affects tools that parse the specification.